Sandeep Joseph runs developer enablement at an Enterprise-plan company and wants to start a lunchtime series where experienced engineers show colleagues how they work with Claude Code. So far he has been guessing at speakers based on who posts most in chat.

The individual usage view in Claude Code usage analytics is a better guide. It lists each team member's email address alongside their total lines of code accepted for the current month, which helps reveal power users who can pass best practices on to the wider team. On Enterprise plans, Owners, Primary Owners, and Admins have access; this requires a Chat + Claude Code seat for usage-based plans or a Premium seat for seat-based plans. Sandeep opens Analytics > Claude Code, selects the Usage tab, and clicks "Export" to get a CSV of emails and line totals.